A stateless modern handler, in Model Context Protocol terms, is a handler for the 2026-07-28 revision that is constructed anew for each request. It cannot hold state between calls. When you write your own test servers for the MCP Inspector this way, any mutation runs against a throwaway server instance, and the next read does not see the change. The limitation follows from modern connections being sessionless and per-request.